"I paused it, so why is traffic still arriving?" asks a developer at a coffee-roasting company. He stopped Claude's screening seconds ago so he could swap his server's database, and a few calls keep landing.

That delay is expected with Inference hooks, the Claude Enterprise feature that asks your AI security server for an allow or deny verdict before Claude processes a prompt or tool call. Turning **Enforce verdicts** off on the Inference hooks settings page is the right way to pause. Within about a minute, all checks stop and nothing more is sent to the server. Requests already in flight complete under the old setting.

He should also plan the restart. Automatic recovery applies only to trips of the circuit breaker, which halts enforcement after sustained server failures. A pause he started himself never ends automatically, so **Enforce verdicts** stays off until it is turned back on.